**Crossword clues batched on a client's key**

A puzzle studio generates crossword clues for a magazine and, to bill the client directly, submits batches with the magazine's API key. The submitting code lives in a `limited` cloud sandbox on Claude Managed Agents (beta), where the session belongs to the studio's organization.

That arrangement will return 403. From such a sandbox, Message Batches API, Messages API, Models API and similar requests fail when another organization owns the key, so calls made with the magazine's key must move out.

Switching to the studio's own key leaves one listed Messages API case: a request that redeems a fallback credit fails with any key, returning 400 for the session's organization and 400 or 403 for another. Both errors reach sandboxes in stages from December 14, 2026.